**Q: What changes for our platform, for both EFS and ZDR, now that Anthropic says our customers apply directly?**

For Enterprise Frontier Safeguards (EFS), two jobs leave your side: you don't get Anthropic's eligibility list, and you don't mark customers as eligible. Responsibilities shift to each customer, who must hold their own bucket and key and who reviews their own Safety Cases. Onboarding follows the steps for a customer who applies to Anthropic.

Zero data retention (ZDR) changes in a similar way. Rather than checking which end customers are eligible and marking them, you follow the process for letting end customers apply for zero data retention. All of this holds only when Anthropic has told you that your customers apply directly.